A help-desk agent built on the Claude API pulls tickets from a queue with a custom tool. Support staff report an odd habit: after loading a ticket, the agent stops and asks whether it should really "close this ticket and send the standard reply". At other times it declines to act.

The place to look is the content of the `tool_result`, the block that carries the tool's output back to Claude. When Claude refuses to act on a tool result, or asks the user to confirm instructions that came from one, the likely cause is that the developer's own instructions are being delivered inside it. Here the ticket tool was adding that sentence to its output. Claude is trained to treat instructions in tool results as potentially untrusted third-party content.

The developer removes the sentence from the tool's output and sends it in a `user` turn after the `tool_result` block.